**Why did the Claude SDK move a customer's conversation into a brand-new message thread? I never asked it to.**

Check whether the user profile ID changed between turns. A user profile is the `uprof_` record that identifies an end customer, and a `passthrough` profile is the type for a company that buys API access from you. If a conversation using a message thread switches between a `passthrough` ID and any other ID, or no ID, the request to continue the thread returns a `404` error. The SDK thread helper responds by replaying the conversation in a new thread, which matches what you saw.

To prevent this cause, send the same `passthrough` ID in the `anthropic-user-profile-id` header on every request in the conversation.